**Claude did the job alone**

Ben writes documentation for a hardware company. He switched on the setting for multiple cooperating Claude instances, asked for a misspelled product name to be corrected in two files, and watched a single session fix it with no helpers in sight. He assumes that his setup is broken.

It may be working normally. With Claude Code's agent teams (experimental, disabled by default, enabled by `CLAUDE_CODE_EXPERIMENTAL_AGENT_TEAMS=1`), Claude decides whether to spawn teammates, the independent instances that a lead session coordinates, based on the task. If the task isn't complex enough to warrant a team, teammates may not appear. When they are missing, Ben should check whether his request had enough substance for parallel work. A two-file spelling fix is routine, and for routine tasks a single session is more cost-effective anyway. Several teammates researching different aspects of a problem is a stronger use case.